**Q: I'm writing my own HTTP wrapper for the Claude API's Get Tunnel call. `anthropic-beta` is marked optional for it, so I can skip that one, correct?**

Don't skip it. Get Tunnel (`GET /v1/tunnels/{tunnel_id}`), which fetches an MCP tunnel by ID, does list three headers as optional:

- `anthropic-version`, a string
- `anthropic-beta`, an array of `AnthropicBeta` values
- `anthropic-workspace-id`, a string

The optional label on `anthropic-beta` doesn't settle the matter, though. Get Tunnel is part of the Tunnels API, which is in research preview and requires `anthropic-beta: mcp-tunnels-2026-06-22`. Your wrapper should therefore always include that value in `anthropic-beta`, while `anthropic-version` and `anthropic-workspace-id` can stay optional arguments. The Tunnels API may change without a deprecation period.